**Besides the chat itself, what else travels with a Claude Managed Agents session? I want my agent to work on a repo and use an MCP server that needs a login.**

A session in Claude Managed Agents carries three things, and two of them cover your case. Resources are files, repos and memory stores, attached at startup, so your repository goes there. Vault IDs are references to MCP credentials, which is how the session points to the login for your MCP server. The third item is the conversation, the stream of events going in and coming out. One distinction matters here: the MCP server itself is part of the agent's definition at `/v1/agents`, while the vault IDs that reference its credentials belong to the session.